Say a Python script needs to send a debugging question to Claude Opus 5.6, let the model pick its own depth of reasoning, and display nothing but the answer. The response arrives as a list of content blocks, and a thinking block may or may not be among them, so the script filters on block type.

```python
import anthropic

client = anthropic.Anthropic()
prompt = "Our nightly job fails on the last day of some months. What is the likely bug?"

response = client.messages.create(
    model="claude-opus-5-6",
    max_tokens=16000,
    thinking={"type": "adaptive"},
    messages=[{"role": "user", "content": prompt}],
)

for block in response.content:
    if block.type == "text":
        print(block.text)
```

The `thinking` argument here enables adaptive thinking through the Anthropic Python SDK.